**Q: I'm new to the Claude marketplace and came across something called Leeward Product Management Toolkit. Is it a standalone app, or what exactly am I looking at?**

Leeward Product Management Toolkit is a plugin, listed among the plugins in the Claude marketplace on claude.com. It supplies three kinds of components for product management (PM) work: skills, commands and agents. Its listing describes these as being "for the whole job," meaning that the plugin is presented as spanning the full range of a product manager's work instead of a single task. That breadth is the listing's own description of the plugin. The examples that the listing gives run from market research and strategy through sprint planning and stakeholder updates.